**We run several AWS accounts. Which ID identifies our bucket to Anthropic, and is it a number or text?**

Use the ID of the AWS account that owns the bucket. When you register an Amazon S3 bucket for Enterprise Frontier Safeguards (EFS, in beta) customer-owned storage through the Claude Admin API, `provider_config.account_id` is that account's 12-digit ID, sent as a string. The `type` field beside it is `aws`:

```json
{
  "type": "aws",
  "account_id": "111122223333",
  "bucket_name": "acme-claude-retention",
  "region": "us-east-1"
}
```

The `provider_config` object is what identifies your bucket in the External Storage, Anthropic's record of it. Compare every field with its constraint before you send the request, including `bucket_name` and `region`, which have rules of their own.